A community gardening forum wants to greet members by name and mail them a weekly digest, without asking them to retype details after logging in with Claude.

Signing in with Claude (in beta) covers this through scopes, the values in the `scope` parameter that state what the app is asking for. Four exist, and either client type can request them:

| Scope | What the app gets |
| --- | --- |
| `openid` | An ID token that identifies who signed in |
| `email` | The email address, inside the ID token |
| `profile` | The name, inside the ID token |
| `offline_access` | A refresh token representing the other requested scopes |

`email` and `profile` each need `openid`. The forum therefore sets `scope` to:

```
openid email profile
```

It then takes the greeting name and the digest address from the ID token.